Events from Zoom are reaching Aisha's server at a property management company, but her code rejects each one with "Invalid webhook signature". According to the Zoom plugin's Team Chat troubleshooting guide, in Anthropic's knowledge-work-plugins repository, the cause is a mismatch between her app's Secret Token and Zoom's. The fix is to check `ZOOM_VERIFICATION_TOKEN` in her `.env` file against the Secret Token shown under Zoom Marketplace → Features → Team Chat Subscriptions, and to make sure the token has no extra spaces or characters. For debugging, Zoom's signature arrives in the `x-zm-signature` request header, and the guide logs it alongside the configured token:

```javascript
console.log('Expected token:', process.env.ZOOM_VERIFICATION_TOKEN);
console.log('Signature from Zoom:', req.headers['x-zm-signature']);
```